**I searched for an error my editor showed when launching Claude Code, and someone called it a "wrapper error". What does that mean?**

A wrapper is the program that launched Claude Code for you, such as an IDE extension or an application built on the Agent SDK. Wrapper and IDE errors are printed by that launching program rather than by Claude Code itself. Examples include `Subprocess initialization did not complete within 60000ms`, `Claude Code process exited with code N`, and `Could not locate the Claude CLI on PATH`. They are the exception among Claude Code runtime errors. The other runtime errors and their recovery commands apply across the CLI, the Desktop app, and cloud sessions, because all three wrap the same Claude Code CLI.